**My recurring Zoom webinar runs on a set schedule, so I should use type 6, shouldn't I?**

No, a recurring webinar with a schedule is type 9. The REST API webinars reference in the partner-built Zoom plugin (anthropics/knowledge-work-plugins repository) lists three webinar type values. The value 5 is a single webinar. The value 6 is a recurring webinar with no fixed time, meaning it has no schedule. The value 9 is a recurring webinar with a fixed time, meaning it does have a schedule. The number goes in the `type` field of the request body for `POST /users/{userId}/webinars`, where the reference's example uses 5.